**`POST /v1/messages`, token counting and Message Batches: one set of new rules**

`POST /v1/messages` is the Claude Messages API endpoint, and API version `2026-10-21` introduces breaking changes for it: 400 errors for `document` blocks placed directly in `assistant` messages, for non-empty `citations` on `text` blocks in `user` messages, and for `temperature`, `top_p` or `top_k`. The same changes reach two other places. Token counting follows them, and so does every individual request inside a Message Batch that was created with `2026-10-21`.